**Claude usage limits: factors beyond the plan**

Claude usage limits depend on the plan and on eight additional factors:

- message length
- file attachment size
- current conversation length
- tool usage, for example Research or web search
- model choice
- effort level
- artifact creation and usage
- multi-step tasks, such as running code, creating files or browsing websites

Because of these factors, messages sent on the same Claude plan do not all count equally. The content of a message, the settings chosen and the work Claude performs in response each have an effect.